**Where a Zoom Probe SDK upgrade starts**

Before any validation work, a team upgrading the Zoom Probe SDK pins and records two versions of `@zoom/probesdk`: the current one and the target one. Next it compares the get-started docs, the API reference and how the sample repo behaves. These are the opening two items of the Safe Upgrade Checklist in "Probe SDK Versioning and Compatibility", a reference file of the partner-built Zoom plugin for Claude in the anthropics/knowledge-work-plugins repository.